To approve or deny a blocked tool call in Claude Managed Agents, a client has to identify which call it is answering. The right identifier is the event id of the corresponding `agent.tool_use` event, a value of the form `sevt_...`. Those ids are listed in the stop reason of the paused session:

```
stop_reason: { type: "requires_action", event_ids: [...] }
```

An id from `stop_reason.event_ids` goes into the `user.tool_confirmation` event as its `tool_use_id`.